A one-week clock, measured as 7 calendar days, applies when an organization receives a Safety Case from Anthropic, and spotting the case uses up part of that time along with the investigation and the reply. Internal tooling can take on much of this work. Over HTTP, a team's own tools can pick up every new case, pull its flagged messages, and deliver the team's answer. The interface for doing so is the Safety Cases API, which is in beta.